Cache diagnostics answers a question that Claude API usage numbers cannot: what changed between this request and the last one? When prompt caching stops working, `usage.cache_read_input_tokens` drops to zero, but that field gives no hint about the cause. With cache diagnostics enabled, you pass the `id` of the previous response, and the API compares the two requests and reports where they diverged. Turn it on when cache reads vanish unexpectedly, so that you fix the actual cause instead of guessing. The feature is stable on the Claude API and on Claude Models on Google Cloud (Anthropic managed).